Lyft Silver is a Lyft service for older riders. It pairs a simplified app experience with dedicated one-on-one human support, in which trained agents provide high-touch onboarding and a direct phone line. Lyft reinvested savings from its use of Claude in programs like Lyft Silver. According to Anthropic's case study on Lyft, before Claude the resources for such a program would have been consumed by routine tickets.